# Handover memo to the new owner of our IP allowlist

You now look after the IP allowlist for our Claude Enterprise organization. Our automation edits it through the Admin API (beta, header `anthropic-beta: admin-ip-allowlist-2026-10-22`), where each write replaces the entire list. Four things deserve your attention in the first week.

**The write key is powerful.** Anyone holding a credential that can replace the list can open it to every IPv4 address, or shut out every covered system but their own. Switching the allowlist off does not make a theft harmless. While it is off, a stolen credential can rewrite the list from anywhere, and those ranges apply as soon as someone switches it on. Read every range before you enable it.

**The key does not leave with me.** An Enterprise Admin API key with the `write:ip_allowlist` scope goes on working after its creator moves to another role or departs. Ours belongs in the secrets manager, and it should be deleted once nothing uses it. The inventory tool only looks at the list, so `read:ip_allowlist` is the scope it should have.

**Know your way back in.** While the allowlist is on, a read returns `enforcement.admin_access.type`, which says where admins or owners can reach the settings page after a bad write. With `listed_addresses_only`, you need an address on the list. With `any_address`, any address works if the page is available to the organization, so try it from outside the list before you count on it. A credential that can replace the list is the second route, used from an address that is still listed. When both fail, contact Anthropic support.

**Watch the feed and its reader.** With the Compliance API set up, its Activity Feed records every range that a request adds or removes. A write can block the system that reads the feed, so raise an alert when that system gets a 403.